**Q: A colleague told me the Code Review plugin for pull requests has over 400,000 installs. True?**

Your colleague's figure holds up. The claude.com marketplace listing for the Code Review plugin showed 438,525 installs. That number is the count displayed on the listing at one point in time, so treat it as a snapshot. The plugin it refers to is the one that automates pull request code review using multiple specialized agents working in parallel, with confidence-based scoring of their findings.